**Q: What should my MCP server do if someone sends `tasks/update` with a task ID it has never heard of? Silently ack it?**

Return an error. SEP-2663, the MCP Tasks Extension proposal created 2026-04-27, says that servers SHOULD return a JSON-RPC error when the `taskId` in a `tasks/update` request does not correspond to a known task. The empty acknowledgement is the response for a successful update.

An unknown task differs from an unknown key. When the task exists but an entry in `inputResponses` uses a key that is not currently outstanding, the server SHOULD ignore that entry. The error recommendation concerns the `taskId`, and its level is SHOULD rather than MUST. SEP-2663 has Final status and is kept as a historical record, so the current MCP specification holds the authoritative requirements.